Every morning, a scheduled job written by Kwame starts an agent and then makes follow-up calls to hand over background notes and the day's goal. He would like the whole briefing to travel with the first request.

The optional `initial_events` array of `POST /v1/sessions` (Managed Agents, Claude API beta) does this. It sends events to the session at creation, and they are processed in order. The array holds at most 50 events and supports only two kinds. A `user.message` event sends a user message to the session. A `user.define_outcome` event defines an outcome that the agent should work toward, and the agent begins work on receipt.

Kwame can list his notes as `user.message` events first and place the `user.define_outcome` event after them, since order is respected. Other event types are not supported in this array.